Someone who needs to know which budget lines are over plan can ask Claude to read the spreadsheet in Drive and report them. The same person might have Claude locate a design brief and sum up its open decisions, ask "What files have I worked on in the last week?", or save Claude's summary as a new Drive file. No new chat is needed to move on to a different file or to look closer at the current one. All of this runs through the Google Drive connector, turned on in that Claude conversation.